**New to Claude Code skills. Can a skill skip the permission prompts for the tools it needs?**

It can, through the `allowed-tools` field in the YAML frontmatter of `SKILL.md`. Once the skill is invoked, Claude may use the tools listed there without asking your permission. The grant is temporary.

Three formats are accepted: a space-separated string, a comma-separated string, or a YAML list. This skill pre-approves the `Read` and `Grep` tools with the space-separated form:

```yaml
---
name: my-skill
description: What this skill does
allowed-tools: Read Grep
---
```

Spell the field name exactly, hyphen included. Claude Code ignores a frontmatter field it doesn't recognize and reports no error.